A generalist analyst has been handed her first pharmaceutical company. She has a checklist of questions from other sectors, and her real fear is the question she doesn't know enough to ask.

Claude Opus 5.5 helps here because it works through more of an analysis before asking for direction, and it reads across documents in ways that catch what a surface read won't. An open instruction often surfaces findings the user didn't know to look for. With the 10-K, 10-Q, proxy, trial protocol and patent filings attached together, she can add either line to her prompt:

```
Flag anything that changes the investment thesis.
```

```
Tell me what I should be worried about that I haven't asked about.
```

If a surfaced finding would change her valuation, she traces it back to the cited filings before acting on it.